Three colleagues at a logistics firm tell their admin, Dele, roughly the same thing: "Claude said something about guests or sharing." He is tempted to flip one setting and close all three tickets.

He should collect the exact wording first. Claude Tag, Claude's Slack integration, checks a channel for guests and for sharing across workspaces before it replies there. The messages from those checks look alike, but each has a different cause and fix. Most are refusals, while one is a notice on a reply Claude goes on to give.

For example, "Claude doesn't respond in channels that include guests" means a guest account is present and the guest setting is **Restrict**, so Dele removes the guests or changes the setting. "Couldn't check this channel just now" signals a brief failure, not a configuration error, and another mention usually clears it. Dele matches each text before changing anything.